# Onboarding Note: Your First Day With Our Claude API Terraform Root Module

Welcome. Our root module, the top-level Terraform configuration, uses Anthropic's beta Terraform provider against the Claude API. Before running anything, check that your Terraform is version 1.11 or later, since write-only secrets need it. The `.terraform.lock.hcl` file is meant to be in Git, so commit it and keep it out of `.gitignore`.

The provider setup has three blocks:

```hcl
terraform {
  required_providers {
    anthropic = {
      source  = "anthropics/anthropic"
      version = "~> 0.3.0" # replace with the newest minor version on the Registry
    }
  }
}

variable "organization_id" {
  type = string
}

provider "anthropic" {
  organization_id = var.organization_id
}
```

The first block names the provider and constrains its version. The `0.3.0` is a stand-in for the newest minor version on the Terraform Registry. The second declares an input variable, and the third hands that variable to the provider.

The variable exists because the Claude API requires `organization_id` and the provider block is the only place that sets it. To supply the value from your shell, export `TF_VAR_organization_id`, which Terraform reads into the declared variable, and the provider block passes it on.

You can find the value in two places. The Organization settings page in the Claude Console shows it as a UUID, and the Anthropic CLI prints it when you run `ant auth status` after logging in.